**Can a finance analyst build her own tool?**

A finance analyst keeps a messy spreadsheet for month-end tasks and would like to replace it with a proper internal app. She is not a developer, and she wonders whether any platform is meant for people in her role.

Major's listing on the Claude Marketplace describes it as "a governed platform where anyone at your company can build, ship, and run internal apps, workflows, and AI agents." The word "anyone" includes non-engineers. The listing names the groups that use Major to build their own tools: operations, finance, and go-to-market teams. It adds that they do so with IT in control.

By that account, the analyst could take her tool through all three stages in Major: building it, shipping it, and running it, while her company's IT group governs the platform.